**If we block `*.claudemcpcontent.com`, does Claude Desktop break entirely?**

No. The effect is limited to interactive widgets. Claude Desktop and claude.ai use generated subdomains of `claudemcpcontent.com` to load the widgets that display some tool results in a conversation, such as the MCP Apps offered by some connectors. With `*.claudemcpcontent.com` blocked, those widgets don't load, while everything else in the app keeps working.

That is a milder outcome than blocking Anthropic's CDN hosts, such as `assets-proxy.anthropic.com` and `*.claudeusercontent.com`, which can prevent Claude Desktop and claude.ai from loading. If your users rely on connectors that provide MCP Apps, allow `*.claudemcpcontent.com` with the wildcard in place.